The engineering assistant at a scooter-rental company has grown unwieldy. One agent carries every tool and a sprawling prompt that covers vulnerability checks, documentation and feature work. A few of its design problems also deserve stronger judgment than the rest.

Claude Managed Agents (beta) has a delegation pattern for each complaint. Specialization routes work to agents with domain-focused system prompts and tools, such as a security agent or a documentation agent, instead of loading one agent with every capability. The developer creates those two agents and lists them in `subagents.predefined_agents` in the lead agent's `multiagent` block.

Escalation means consulting a more capable agent or model on a subset of complex subtasks. To consult a model, the developer gives the session an advisor, which the primary thread (the lead agent's event stream) consults mid-turn. On Amazon Bedrock, advisor models and the `multiagent_20261001` type are not available.